**A conversation between a finance analyst and a platform engineer**

The company uses Claude Enterprise, and the analyst has heard about the Usage and Cost Analytics API's beta reports by claude.ai project and project tag (a key-and-value label on a project, such as `cost_code` set to `CC-4410`).

**Analyst:** I only need a spreadsheet of spend per cost code. Do I have to wait for you to write something?

**Engineer:** No. Open the spend by project or tag page at claude.ai/admin-settings/usage/projects. It gives totals and a CSV file with no code, for the periods that the page offers.

**Analyst:** Then when is the API worth your time?

**Engineer:** When we load each project's usage and cost into our own systems, charge work back to a cost center or another code, rank projects by cost, or want the figures for just one project or code.

**Analyst:** Will your numbers match the page?

**Engineer:** They may differ. The page's totals include tags on chats and sessions. A project tag report counts only tags on the project itself, so a tagged chat outside any project has no tag value there. Including chat and session tags in an API report is a separate option that I would have to use.

**Analyst:** Could the report stop one person from overspending?

**Engineer:** That's a different tool. A spend limit on each member is set with the Spend Limits API.

**Analyst:** Our app team has a Claude Console organization. Same report?

**Engineer:** No, project and project tag reports exist only for Claude Enterprise organizations. For the Console organization, the Usage and Cost Analytics API breaks cost down by workspace instead.